**Getting typed letters into a Claude Code mod's text field**

Letters that the user types reach a Claude Code mod's text field, the `Input` element, after that field holds the focus, and the user moves between controls with Tab. The pane containing the field, which is the sidebar or framed region that the mod draws in, can ask for the keyboard when it opens. The mod makes that request by passing `focus: true`, as in this JavaScript line:

```javascript
await $.ui.open({ id: 'gallery', focus: true, closeOnEscape: true })
```